"Anthropic approved us, so why hasn't anything changed?" a hotel group asks the vendor of its guest-messaging tool. Approval is one of two conditions when a customer applies to Anthropic for Enterprise Frontier Safeguards (EFS). The customer must also accept the EFS terms in the Verification Portal.

After both happen, three features on the customer's user profile become `active`: `storage`, `cmek` and `human_review_exemption`. The vendor watches for this on Claude Platform by retrieving the user profile on a schedule (`GET /v1/user_profiles/{id}`), here with the Python SDK:

```python
client = anthropic.Anthropic()

profile = client.user_profiles.retrieve(profile_id)
```

With all three `active`, the next step is setting up the hotel group's bucket and key. The response might not show a decline, so the vendor also asks the customer where the application stands.